Leila Oyelaran runs operations for a regional furniture retailer and spends much of her week asking why the numbers moved. She already uses Claude, and she wonders whether something can bring analysis of her business into those chats without hiring another person to dig through reports.

One option is Orion by Gravity, a plugin listed in the Claude marketplace at claude.com/marketplace/plugins/orion. The listing presents it with the line "Get insights from your autonomous AI analyst," which describes the role Leila wants filled: software that does analyst work on its own and hands her the findings. To get it, she opens that page and selects Add to Claude, a link that opens in a new tab.